Anthropic's forward deployed engineering (FDE) team says most enterprises it works with have anywhere from tens to hundreds of proposed agentic use cases. Its first job is to help narrow that backlog to the ones that are high value and ready to build. Each candidate passes through two checkpoints. Checkpoint 1 asks whether it is agent-shaped, through both a technical and a commercial lens, and Checkpoint 2 asks whether it is ready to build. The two answers sort it into Build, Delay, Redirect or Backlog, and one of those buckets advances it to the Discover and design phase.